A QA lead has to tell her manager how an AI security review went on a particular pull request: whether it finished, how it ran, and what it flagged. She wonders where to find those details afterward. The SAST Evaluation Tool (SAST is Static Application Security Testing) in the GitHub repository anthropics/claude-code-security-review generates a JSON file in its output directory, which is `./eval_results` by default. That file holds the success/failure status, runtime metrics, the security findings count, and detailed findings. Each detailed finding comes with a file, a line, a severity and a description, so she can point her manager to the exact place in the code. The README's example of an output file name is `pr_example_repo_123.json`, matching its sample PR `example/repo#123`.